Going through a log full of identifiers, a support engineer needs to pick out the one for an item attached to an agent session. He also wants to know when that item was created and when it was updated.

The example response of the Claude API's Get Session Resource endpoint (Managed Agents beta) shows what to look for. Its resource ID starts with `sesrsc_`, and it carries two timestamps:

```json
"id": "sesrsc_011CZkZCKr6eXym1gWMPdQiu",
"created_at": "2026-03-15T10:00:00Z",
"updated_at": "2026-03-15T10:00:00Z"
```

That sample describes a GitHub repository resource, and both timestamps happen to hold the same value. He searches the log for `sesrsc_`, places the match in the `resource_id` position of `GET /v1/sessions/{session_id}/resources/{resource_id}` alongside the session's ID, and reads `created_at` and `updated_at` from the reply.